`boot_option=2` in NVS (the device's stored settings), together with a custom `main.py`, is required for BLE peripherals on the Cardputer-Adv (ESP32-S3), according to the m5-onboard skill in Anthropic's cwc-makers plugin. The UIFlow firmware's default, `boot_option=1`, starts a background Flow-pairing BLE advertise that wedges the NimBLE controller. Later `gap_advertise(adv_data=...)` calls from user code then hit OSError(-519) "Memory Capacity Exceeded" regardless of payload shape. The device ends up advertising with empty AD fields, which iOS and the desktop Claude Buddy app filter out.